**Q: I ran `/design` in Claude Code and it published a canvas. I assume it's view-only, so do I screenshot the mockups to get them into my slides?**

The canvas is editable, and you don't need screenshots. The `/design` command (Claude Code v2.1.265 or later) publishes its artboards as a Claude Design artifact. Open that artifact in a desktop browser to review them. There you can select an element on an artboard and change it, and your edits save automatically. When a mockup is ready for your slides, export it: each artboard can be exported as PNG or PDF.